A later git run by you, by Claude Code, or by CI could write files or start programs outside Claude Code's Bash sandbox if a sandboxed command had earlier left malicious files in the repository's git data. This is possible because sandboxed commands can write to parts of the `.git` folder. To reduce the exposure, either block writes to `.git` or pair the auto permission mode with the sandbox mode named regular permissions.